**One change, two very different follow-up jobs**

After a code change, someone has to hunt for concurrency bugs and someone has to write and run tests. The first job needs only `read`, `glob` and `grep`; the second must add test files and run them. When delegated work in a Claude Managed Agents (beta) multiagent session diverges like this, create one agent per skill, pick its model (for example `claude-sonnet-5-6`), keep its `system` prompt narrow and restrict its tools to the job. Put each agent's ID on the coordinator's roster, alongside `{"type": "self"}`. These agents are called dedicated specialists.